Relaying user input through a `role: "system"` message lets an application on the Claude Messages API deliver words typed while Claude was running tools, without restarting the turn. The entry goes after the `user` message that holds the `tool_result` blocks:

```json
{"role": "system", "content": "The user sent the following message while you were working: also update the changelog before you finish."}
```

It works on supported models such as Claude Opus 5.6, but not on Claude Sonnet 5.5 or Claude Haiku 5.5. Only input from the conversation's own end user may be relayed like this.